**Q: I'm pretty new to this. Our Claude Enterprise organization accepted Anthropic's BAA, and a colleague wants to try the tools for making slides, docs and designs. Does the agreement extend to those?**

It does not. Claude Design, Claude Slides and Claude Docs are all beta features, and none of them is covered under Anthropic's Business Associate Agreement (BAA). Accepting the BAA covers only the listed eligible features for the single organization that accepted it. In Claude Enterprise those include Chat, Voice, Web search, Research, projects in chat, artifacts in chat, and File creation & code execution (excluding network access and external sites). The BAA also excludes Claude in Office, another beta feature.